**Questions and answers: one Claude API beta in HTTP and in Python**

*What does a beta header do?* It opens access to an experimental feature or a new model capability ahead of its arrival in the standard Claude API. The value is the beta's exact name, as given in the documentation for that feature.

*What does the request look like without an SDK?* It is an ordinary call to `/v1/messages` with an added `anthropic-beta` line. Here the value is `context-management-2025-06-27`, the name of the context editing beta:

```http
POST /v1/messages
Authorization: Bearer YOUR_API_KEY
anthropic-version: 2026-10-21
anthropic-beta: context-management-2025-06-27
content-type: application/json
```

*How is the same beta requested from the Python SDK?* The call goes through `client.beta.messages.create`, with the name in `betas`:

```python
client = Anthropic()

response = client.beta.messages.create(
    model="claude-opus-5-6",
    max_tokens=1024,
    messages=[{"role": "user", "content": "Hello, Claude"}],
    betas=["context-management-2025-06-27"],
)
```

*Does the Python code also have to set the header?* No. The SDK sends `anthropic-beta` on the caller's behalf, using the names in `betas`.

*Is the parameter called `betas` in every SDK?* Not quite. C# and Go capitalize it as `Betas`. Java passes a name with the `.addBeta()` method, and Rust with `.add_beta()`. In each language the SDK handles the header.